**Q: My preview shows one invalid address out of a dozen. I figure I can just type yes and the TRES skill uploads the good ones?**

No. After the on-chain preview, the `tres-wallets-upload` skill in the TRES Finance plugin for Claude Code tells Claude that if there are any errors, it should have you correct and re-paste the data before proceeding.

The confirmation prompt is for the other two cases. If the only flags are warnings for wallets that already exist in Tres, Claude asks: "Ready to upload? Existing wallets will be updated. Type **yes** to confirm." If all rows are valid, it asks: "Ready to upload N wallets to Tres Finance. Type **yes** to confirm." Your confirmation moves the flow on to Step OC-6, the final confirmation.